Container IDs identify the code execution containers in which programmatic tool calling runs on the Claude API, and monitoring them is how you verify proper reuse. Reuse matters when you make multiple related requests: sharing one container among them maintains state. An application that intends a series of requests to build on each other should therefore reuse the container and watch the IDs to confirm that this is happening.